`total_cost_usd` includes a session's earlier spend when a Claude Agent SDK `query()` call resumes that session. Claude Code saves the session's totals to its transcript when the process exits normally, then restores them when a later call resumes or forks the session. The latest result therefore holds the session total, which is still a client-side estimate. Summing results across those calls double-counts the restored spend. Versions of Claude Code before v2.1.277 started a session resumed through the SDK at zero instead.